**What `anthropic-workspace-id` and the API key each decide in Claude Tag calls**

`anthropic-workspace-id` decides nothing in the Claude Tag API, which ignores the header because no part of Claude Tag belongs to a Claude Platform workspace. The Enterprise Admin API key is what sets the target: each request acts on the Claude Enterprise organization that owns the key. For that reason, requests to this beta API never name an organization themselves.